Two consecutive Claude API requests use the same model, the same system prompt and the same tools, yet the second one has rewritten, moved or deleted a message that the first already contained. The history was modified where it should only have been extended. Cache diagnostics, which compares a request against the response `id` passed as `diagnostics.previous_message_id`, places the first divergence in the `messages` list and gives the cache miss reason the type `messages_changed`.